# Pre-launch checklist for a feature that uses web fetch

Run through these items before releasing a Claude Messages API feature that includes web fetch, the server tool for retrieving webpages and PDFs.

1. **Confirm that the organization permits the tool.** An admin can switch web fetch off at platform.claude.com/settings/capabilities, the Capabilities page of the Claude Console. While it is off, requests carrying the tool are rejected with a 400 `invalid_request_error` that says web fetch is not enabled.

2. **Ask about organization-level domain lists.** On that same page, with web fetch on, an admin can set allowed or blocked domains.

3. **Pick one domain field for the request.** `allowed_domains` means "fetch only from these", and `blocked_domains` means "never fetch from these". A single tool definition cannot hold both.

4. **Set a fetch cap deliberately.** Omitting `max_uses` leaves the number of fetches unlimited. Choose a value that leaves room for failures, since an unsuccessful fetch spends one use of the per-turn allowance.

5. **Check for resumption tokens.** If the feature uses Resumable Messages (beta) and resumes a turn with a token, `max_uses` bounds each request, and the turn can make more calls than the number suggests.

6. **Decide whether client tools may supply URLs.** URLs in client-side tool results are fetchable unless `url_sources` excludes them. Setting `client_tool_results` to type `none` blocks URLs that appear only there.

A definition that applies items 3, 4 and 6:

```json
{
  "type": "web_fetch_20250910",
  "name": "web_fetch",
  "max_uses": 10,
  "allowed_domains": ["example.com", "docs.example.com"],
  "url_sources": {
    "client_tool_results": { "type": "none" }
  }
}
```

These three settings reduce data exfiltration risk, and some risk remains. Web fetch should be used only in trusted environments or with non-sensitive data.